After her company moved Claude Code traffic behind an internal proxy, a mobile developer noticed that big file writes now seem to hang before anything appears. On a personal machine connected straight to the Anthropic API, the same task looked lively.

The proxy explains the difference. Fine-grained tool streaming, which streams tool inputs as Claude generates them, is off by default whenever an `ANTHROPIC_*BASE_URL` variable points at a gateway or proxy, and without it long file writes can look stuck. Her work machine has `ANTHROPIC_BASE_URL` aimed at the company proxy.

Setting `CLAUDE_CODE_ENABLE_FINE_GRAINED_TOOL_STREAMING` to `1` turns streaming on in that setup:

```bash
export CLAUDE_CODE_ENABLE_FINE_GRAINED_TOOL_STREAMING=1
claude
```

The change applies to new conversations, so she starts a fresh one to see tool inputs stream.